One engineer is building a hiking-journal product that calls Claude from three places: her laptop during development, a CI pipeline backed by the company's identity provider, and an iPhone app. She had assumed a single pasted secret would serve all three.

With the Claude API, the way to authenticate is chosen by where the code runs. On her own computer, she signs in with the CLI:

```
ant auth login
```

For the CI pipeline, Workload Identity Federation is the method to use, as it is for a server that has an identity provider. Code running anywhere else uses other methods. App Attest is the one for an iOS or macOS app, which matches her iPhone build, and a Developer API key is another of these options.